Last spring, an insurance quoting startup renamed `acme/portal` to `acme/portal-legacy`, and a different team later created a new `acme/portal`. A database table written before the rename still lists `acme/portal`, and a scheduled job is about to push that table as the repositories Claude may change from Slack.

Sending it unchanged is risky. The job updates a Claude Tag Bundle, which grants Claude GitHub access wherever it is attached in Slack, and a renamed repository's former name can grant access to another repository that took the name. Here, the stale row could open the new team's code.

The fix is an ordering rule. Call `client.beta.organization.claude_tag.bundles.repositories.retrieve` in the Python SDK first, refresh the stored names from that response, and only then send the update. These calls are part of the Claude Tag API, a beta for Claude Enterprise organizations only.